An office manager at a plumbing firm likes the idea of an assistant that can work with the company's records, but he has two questions first. Which parts of the business would it reach, and could something change without his seeing it? The Claude marketplace listing for the Jobber plugin answers both. On reach, it says that users can get answers and take action across six areas of their Jobber account: clients, quotes, jobs, invoices, payments, and schedule. On control, it states: "Review and approve changes before they're made." According to the listing, then, a change to a client's record would come to the office manager for review and approval first, and would be made only after that step.